**`allowed_tools` does not limit which tools Claude can call**

The `allowed_tools` option in the Claude Agent SDK (`allowedTools` in TypeScript) pre-approves calls, and it isn't an exclusive list of available tools. Any tool in the session that appears in neither `allowed_tools` nor `disallowed_tools` remains callable by Claude. When a call to such an unlisted tool needs approval, it falls through to the permission mode, which is the session-wide setting (such as `default`, `dontAsk` or `bypassPermissions`) that governs how Claude uses tools.